Why do the TLS settings in the quickstart for MCP tunnels, a Claude Platform research preview, use paths that start with `/data`?

```yaml
tls:
  cert_file: /data/tls.crt
  key_file: /data/tls.key
```

They are container paths. Docker Compose mounts the host's `./data` read-only at `/data`, and it mounts `./config/mcp-proxy.yaml`, also read-only, at `/etc/mcp-gateway/config.yaml`. Both mounts belong to the `mcp-proxy` service. Its image, `us-docker.pkg.dev/anthropic-public-registry/images/mcp-proxy`, is referenced by sha256 digest, the same way as `cloudflare/cloudflared`.